**Same prompt, no settings touched, different starting point**

A travel itinerary planner swaps Claude Fable 5.2 for Claude Sonnet 5.6 by editing only the model name. Its developer assumes every unspecified setting carried over unchanged.

One did not. The effort parameter steers how much a model thinks under adaptive thinking, and its default on the Claude API depends on the model:

| Default effort | Models |
| :-- | :-- |
| `high` | Claude Mythos 5, Claude Fable 5.2 |
| `medium` | Claude Opus 5.6, Claude Sonnet 5.6, Claude Haiku 5.5 |

The swap moved the planner from `high` to `medium`. Setting effort explicitly keeps the value from shifting with the model. Before doing that for other models, check Anthropic's model comparison: one shown without a default effort value doesn't support the parameter. Claude Mythos 5 is open only to verified organizations.